Yusuf, a developer, wants to group note-taker records by meeting so he can see how often the same recurring call is covered. He looks for the meeting's URL in the start record and finds none.

In the Compliance API activity feed (`GET /v1/compliance/activities`), the `meeting_assistant_started` record for the Claude Meetings assistant does not carry the meeting link. The grouping key he needs is the optional `meeting_digest`, a keyed hash of the meeting's code or ID. It is the same on every record of the organization that carries it for that code or ID, and `meeting_assistant_stopped` records use it the same way.

Yusuf groups by `meeting_digest` to collect all records for one meeting code, and by `meeting_assistant_id` to separate individual runs of the assistant. Since `meeting_digest` can be null, he handles records without it separately.